Nothing forces an organization with both Claude Enterprise and the Claude Platform to pick a single analytics API. It can provision an Analytics API key in claude.ai and a Console Admin API key in the Claude Console, then use each API for its own data. A shared listing under the Admin API reference does not merge them: the Claude Enterprise Analytics API and the Claude Code Analytics API remain distinct.